# Questions about legacy and modern MCP traffic in the MCP Inspector

Here *legacy* means the Model Context Protocol before its 2026-07-28 revision, and *modern* means the protocol as of that revision.

**How long does a log level last on a legacy connection?**
It lasts for the session. One `logging/setLevel` request from the client is enough, after which the server emits `notifications/message` at or above that level until the session ends. The Inspector's **Logs** tab exposes this as a **Set Active Level** selector with a **Set** button, and the repository's test server config `test-servers/configs/logging-legacy-http.json` demonstrates it.

**Can a client call `logging/setLevel` on a modern connection?**
No, the method is gone. The client opts in on each outgoing request by stamping `_meta["io.modelcontextprotocol/logLevel"]`.

**May a modern server send logs for a request that lacks the stamp?**
It MUST NOT emit `notifications/message` for a request that did not opt in.

**How do modern logs reach the client?**
Those emitted during the handling of a request are carried on the SSE response stream of that same request.

**Does the Inspector opt in automatically on modern connections?**
Yes. As a debugging tool, it defaults each server to the most verbose level, `debug`. Setting `modernLogLevel: "off"` on a server opts it back out by default.

**Where does a modern server describe itself?**
The `server/discover` request supplies the server's `capabilities` (with `extensions` among them), its `instructions` and its `supportedVersions` list. For the name and version, read the result's `_meta` at `io.modelcontextprotocol/serverInfo`.